**In Claude Code's streamed JSON, how can I tell whether a message came from the main conversation or from a subagent?**

Look at the `parent_tool_use_id` field. With `claude -p --output-format stream-json`, messages from subagents, and from skills that run in a subagent, appear in the stream as ordinary `assistant` and `user` messages. The message type alone therefore won't separate them from the main conversation.

On a message from a subagent or a skill running in one, `parent_tool_use_id` says which run the message belongs to. On a message from the main conversation, the field is `null`. A parser can treat `null` as the main thread and group all other messages by the field's value to get one set of messages per run.